**True or false: five beliefs about CMEK on Claude Platform on AWS**

Each statement concerns customer-managed encryption keys (CMEK), where an AWS KMS key from your own account is attached to a workspace on Claude Platform on AWS.

**1. "If we attach the wrong key, we can swap it next week."**
False. An attachment is final. The Claude Console offers no way to remove the key from the workspace or to put a different key in its place.

**2. "Anthropic can restore our data if the KMS key gets deleted."**
False. Once the key is gone, Anthropic can't recover the data that the key protects.

**3. "Attaching a key changes more than the encryption setting."**
True. It also enables Access Transparency for that workspace, unless the feature was already enabled there. Access Transparency has no off switch. Anthropic can refuse to attach the key if it hasn't approved the organization for Access Transparency or if the Compliance API is off.

**4. "The alias ARN for `anthropic-cmek` works in the KMS key ARN field."**
False. Giving the key an alias is fine, but the field needs the ARN of the key itself. Choose the key from the list, or use **Enter ARN manually** when it doesn't appear. Alias ARNs and multi-Region keys are both rejected.

**5. "We can see in AWS that the key is being called."**
True, with a condition on timing. AWS CloudTrail logs the calls to the key once the attached key takes effect for the workspace.